**Which variable carries the SMTP credential for self-hosted Claude Managed Agents, and where do I define it on Compose versus Kubernetes?**

The server reads `CMA_MAIL__PASSWORD` from its environment. On Docker Compose, define it in `.env`. On Kubernetes, add it to the `cma-server-keys` Secret.

That Secret name has two exceptions. When `server.secretName` is set, use the Secret it names. When your values file has `earlierNames: true`, the earlier object and command names apply instead.

Some SMTP servers need no sign-in. In that case, delete `username` from the `mail` settings and leave the password unset. The two belong together: with only one of them set, the server can't send email.